Discovering templates, hot reloading and running database operations are grouped together in the backend of the email-agent demo from the anthropics/claude-agent-sdk-demos repository, and the UI State and Components System assigns them to UIStateManager. Managing the instances of UI components is a separate job. A developer tracing instance management in that backend will find it under ComponentManager rather than UIStateManager.